**Q: I want to share a few Claude Code plugins with my team through a marketplace. What actually defines one?**

A single JSON file named `marketplace.json` defines a Claude Code plugin marketplace. It holds three things: the marketplace's name, its owner, and one entry for each plugin the marketplace offers. Those correspond to the required top-level keys `name`, `owner`, and `plugins`. The `owner` object needs a `name`, and `email` and `url` are optional. Each object in the `plugins` array needs a `name` and a `source`, where the source tells Claude Code where to fetch that plugin. Your teammates type the marketplace name after `@` when they install, as in `my-plugin@my-marketplace`.